"⚠️ Disclosed documents may have use restrictions. Confirm this use is permitted before proceeding." This warning is meant to appear when documents came through disclosure or discovery in legal proceedings and the user has not confirmed a permitted use. The confirmation sought reads: "This use is within the proceedings in which the documents were disclosed, or I have permission / consent, or the documents are now public." Asking where the documents came from and raising the warning are both steps that the privilege-log-review skill, in the litigation-legal plugin of Anthropic's claude-for-legal repository, assigns to Claude before work on the documents begins.